Last time a purchasing agent sent a casting out for bids, three suppliers answered in three formats, and he lost an afternoon lining them up. In Anthropic's Claude for Manufacturing plugin, saying "source this part" or "get quotes on this" starts `supplier-quote-request`. The skill builds the package that goes to suppliers and tells him exactly which items a complete package needed that it could not find. It mandates the shape in which bids return: unit price at each quantity, tooling priced separately, and lead time split, so the responses can actually be compared. Two checks guard the package. If the drawing revision in his library disagrees with the revision in the ERP, the skill stops outright. If the part turns out to have exactly one qualified supplier, it says so loudly.